**Q: I've been using the Claude Security plugin inside Claude Code. Is there a way to get a command I can type in my own shell to kick off a scan?**

Yes. The Claude Security plugin for Claude Code, published in the GitHub repository anthropics/claude-plugins-official, includes a skill named `install-cli` for this purpose. The skill writes a command called `claude-security` to `~/.local/bin`, so that you can run a scan by name from your shell. Its description in the SKILL.md file reads: "Write the claude-security command to ~/.local/bin, to run a scan by name from your shell."

Note the two different names. The skill that performs the installation is `install-cli`, and the shell command it leaves in `~/.local/bin` is `claude-security`.